**Where admins manage held results from members' own tools**

Deciding which results Claude keeps back for review, when those results come from a member's own claude.ai tools used in a Slack channel, is an admin task on the Team and Enterprise plans. To handle it, the admin goes to `claude.ai/admin-settings/claude-tag`, finds **Claude's access**, and opens the tab named **Personal connectors**. That tab is the Claude Tag admin control for this kind of review.